# Troubleshooting sign-in to a plugin's MCP server in Claude Desktop on 3P

These entries apply to a remote MCP server that a plugin declares in `.mcp.json` and that requires OAuth. The server's row is under **Plugins**, then the plugin, then **Connectors**.

**The server works in chats but not in Code, or the reverse.** There are two separate sign-ins per user: one for **Code** and one for the rest of Claude Desktop. Complete the missing one.

**Connect isn't available in Code.** The button works only while a local Code session that loads the plugin is running. Start such a session and click **Connect**. That sign-in covers local Code sessions.

**The user can't find Connect outside Code.** The row's own button, such as **Check status**, comes first, and **Connect** follows. This sign-in covers tasks, chats, and scheduled tasks in the Claude tab on that device, and it works where Code is turned off.

**A scheduled task asks for approval although the user is signed in.** This is expected. The run asks about the server's tools as it does for other MCP tools that have no `toolPolicy` entry.

**Sign-in outside Code fails.** Check the main requirements in three places:

| Place | What must be true |
| - | - |
| Device | `disableDeepLinkRegistration` is unset or `false`, and the browser can open `claude://` links |
| Server entry | No `oauth.clientId`, no `headersHelper`, and no `${…}` placeholder in `url` or `headers` |
| Authorization server | Supports dynamic client registration and accepts `claude://claude.ai/mcp-auth-callback/sdk` as a redirect URI |

A server that cannot satisfy these should be replaced with a managed MCP server.